**Finding the automatic refusal retry in your Claude SDK language**

To have refused Claude requests retried from a fallback list (a beta feature), look up the identifier for your language, because the naming varies. Java calls it an interceptor, `BetaRefusalFallbackInterceptor`, and C# calls it a handler, `BetaRefusalFallbackHandler`. PHP omits the Beta prefix: `RefusalFallbackMiddleware`. TypeScript offers `betaRefusalFallbackMiddleware()`, and Go offers `betafallback.BetaRefusalFallbackMiddleware()`. Python uses `BetaRefusalFallbackMiddleware`, while Ruby namespaces it as `Anthropic::BetaRefusalFallbackMiddleware`. Developers working with the `ant` CLI or the Rust SDK have no such middleware.